`the database has not applied` in the startup log of a self-hosted Claude Managed Agents server points to the database tables as the reason risk detection isn't in the console. The fix is to run the migration again. On Kubernetes, apply the change, which runs the migration. On Docker Compose, run these two commands in order:

```bash
docker compose up -d
docker compose restart cma-server
```

On any other deployment, run the following command and then restart the servers:

```bash
cma-server migrate
```